**How to revise a document set under the k12-lesson-differentiation skill**

When a teacher asks for changes to the plan or tier documents that Anthropic's `k12-lesson-differentiation` skill has produced, the skill gives Claude a procedure meant to keep all four documents in sync.

1. **Re-read the requirements.** Open `references/output.md` again before any revision turn.

2. **Edit the baseline first.** Make targeted edits to `differentiation.json`, the file from which every document is built, before touching the documents.

3. **Change shared content once.** Content used by several documents is edited in `shared`. After that single edit, each document that pulls it follows identically.

4. **Keep one-tier changes local.** A change aimed at a single tier goes in that tier document's blocks. Forking shared content to get a tier-specific version is never allowed. The edit must still keep the subject file's R4 rules, which cover below-level scaffolds with a density cap, and its R7 fade pattern, which belongs to the rule on within-level progressive scaffolding.

5. **Hunt for leftovers.** Re-read every document and fix each sentence that still mentions the old context, names or numbers. The skill calls this stale prose and names it the most common consistency failure.

6. **Carry the change into the documents.** Follow the file for the output path in use. On Docs and canvas, update only the parts and pages whose content changed. For Word documents, re-render.